`data` and `next_page` are the two fields returned by List Tunnel Certificates (`GET /v1/tunnels/{tunnel_id}/certificates`) in the Claude API. `data` is an array of `BetaTunnelCertificate` objects, ordered by `created_at` descending. `next_page` is a string or null: the pagination cursor for the next page, or null if no more results exist. The endpoint is part of the Tunnels API, a research preview that requires the `anthropic-beta: mcp-tunnels-2026-06-22` header and may change without a deprecation period.